**Q: LetsBot connector in Claude: anything for answering or passing along an existing message?**

Three tools cover that. The LetsBot connector, which lets Claude read and act on your data in the LetsBot WhatsApp Business management platform, provides `reply_to_message` for replying to a message, `send_reaction` for reacting to one, and `forward_message` for passing one on. They are listed as separate tools from the ones named for a message type, such as `send_text_message` and `send_image`. To answer a message, the matching tool is `reply_to_message`; to pass it on, it is `forward_message`.